Forty lines of hand-written signature comparison sit in the event endpoint of a crop-monitoring service, and nobody on the team is confident that they're right. The endpoint receives notifications about the service's Claude agent, and a mistake would let forged requests through.

The Anthropic Java SDK replaces that code. For webhooks from Claude Managed Agents (beta), `client.beta().webhooks().unwrap(...)` checks the signature, checks the timestamp, and parses the event. When verification doesn't succeed, it throws `AnthropicWebhookException`.

```java
try {
    var webhookEvent = client.beta().webhooks().unwrap(UnwrapWebhookParams.builder()
        .body(rawBody)
        .headers(Headers.builder().putAll(requestHeaders).build())
        .build());
    // handle webhookEvent
} catch (AnthropicWebhookException e) {
    // reject the request
}
```

`rawBody` must be the request body as received, not re-serialized. A client built with `fromEnv()` takes the signing secret from `ANTHROPIC_WEBHOOK_SIGNING_KEY`.